**`custom_id` in the Batch API**

`custom_id` is the label attached to each request in a Batch API batch for Claude. Results can arrive in any order, so this label is how a result gets matched to the request that produced it, and it has to be unique within the batch. When an eval sends every case to several models, the case ID alone would repeat. Join the case ID to the model name instead, as in `r041_claude-haiku-4-5`.